**Anthropic Directory**

The Anthropic Directory, at claude.ai/directory, is a browsable list of reviewed connectors. These connectors run on the same Model Context Protocol (MCP) infrastructure that Claude Code uses. As a result, any remote server in the Directory can be added to Claude Code with the `claude mcp add` command. Confirm that you trust a server before you connect it.